An amendment to the Model Context Protocol (MCP) governance structure is a change to the rules that organize the project and its decisions. Only Lead Maintainers, the role with final decision authority in MCP, can propose one. The amendment takes effect when two-thirds of all Core Maintainers, the group that drives overall project direction, approve it. That vote alone is not enough: MCP is established as a Series of LF Projects, LLC, and an approved amendment also needs the approval of LF Projects, LLC.